**Design note: laying out a large team of agents in Claude Managed Agents**

Suppose a lead agent in Claude Managed Agents (beta, header `managed-agents-2026-04-01`) should hand work to many specialists. With the `multiagent_20261001` type, which is not available on Amazon Bedrock, the lead names saved agents in two lists: `subagents.predefined_agents` for tasks that it delegates itself, and `workflows.predefined_agents` for programs that run agents in the background. Three rules shape the layout.

*Depth.* Delegation goes down a single level. A tree in which the lead lists a middle manager that has its own `multiagent` block cannot be saved, and the create or update request returns a 400 validation error. The design must be flat, with every listed agent free of `multiagent`.

*Width.* Each list holds at most 20 unique agents, and the two lists are counted separately. The cap covers distinct agents rather than running instances, since the lead can call several copies of one subagent within the session's thread limit. Thirty files to analyze therefore do not call for thirty entries.

*Geography.* An agent definition can pin an inference geography through `inference_geo` in its `model`. Either the lead and all the agents in both lists pin the same one, or none of them pins any. A mismatch gets a 400 validation error when the agent is saved, and the check repeats when a session-create override changes a pin.

Once the layout is saved, running it takes one call in the Python SDK, which references the lead:

```python
session = client.beta.sessions.create(
    agent=lead_agent.id,
    environment_id=environment.id,
)
```

The lead then delegates to its listed subagents as needed. It can also delegate to inline agents, which are unsaved agents that it defines while handing out work, unless you turn those off.